**Metrics for continuous evals**

Continuous evals, the suite that regression-tests an agent's configuration in CI, have two leading indicators in Anthropic's AI-native SDLC playbook. One is the eval pass rate over time, which the suite reports on every run. The other is how long a production incident takes to become a permanent eval. For a lagging indicator, the playbook compares regressions caught in CI with regressions found in production, a figure derived from the incident tracker.